**Just added a label to the blocklist. How long until it kicks in, and does it wipe what Claude read yesterday?**

With sensitivity label blocking (beta, Enterprise plans), changes to your list of blocked Microsoft Purview labels usually reach the Microsoft 365 connector within 30 minutes. People using Claude for Excel, PowerPoint, Word, or Outlook may need to reload or reopen the add-in. Nothing is removed from earlier conversations. After the change takes effect, Claude can't open the newly blocked content, but content it already read stays in existing chats. A document that Claude opened in a chat yesterday therefore remains in that chat after you block its label today.